**Questions and answers: how the Claude Files API handles stored data**

*What does the Files API keep?*
It keeps the files a developer uploads, so that later requests can cite a `file_id` instead of sending the content again. Files created by skills or the code execution tool are also reachable through it for download.

*When does a stored file go away?*
There are two triggers. Either the file is explicitly deleted, or it reaches the expiration configured for it. Until one of those happens, the file is retained.

*Does zero data retention cover it?*
No. The Files API's status for zero data retention, abbreviated ZDR, is "Not eligible", and the retention rule above is the detail attached to that status.

*What is its HIPAA status?*
For HIPAA, the US Health Insurance Portability and Accountability Act, the Files API is also marked "Not eligible".

*Which endpoint do those two statuses describe?*
Both apply to `/v1/files`, the Files API endpoint. A list call such as `GET /v1/files` goes to that path.

*Where can a Messages API request refer to one of these stored files?*
On each of the four platforms that support the Files API: the Claude API, Claude Platform on AWS, Claude Models on Google Cloud (Anthropic managed), and Microsoft Foundry (hosted on Anthropic). Managed Agents has a shorter list. Its use of files is listed for the first three of those platforms and not for Microsoft Foundry.

*Who can reach a file while it is retained?*
Any API key with access to the workspace it was uploaded to. Files are not scoped to an end user, a conversation or a session.